**Q: Does Claude Managed Agents need a separate client library? Same question for the Admin API.**

Managed Agents does not need one. Anthropic's client SDKs, the same packages that you use for the Messages API, also cover Claude Managed Agents, the product that runs agents in Anthropic's managed infrastructure. For the Admin API, the answer is "mostly." The SDKs cover most of it, but not all of it, so confirm that the particular admin operation you need is available in your SDK before you design around it. This applies to the client SDKs for Python, TypeScript, C#, Go, Java, PHP, Ruby, and Rust, with Rust still in beta.